**Q: I assume a project like Anthropic's buying agent took a big engineering team, and that only engineers could touch the prompt?**

Neither assumption matches Carl Johnson's account. The Anthropic sales development leader wrote on September 30, 2026 that one engineer built the initial buying agent, a chat agent for prospective Claude buyers, on Claude Managed Agents (beta) in just a few weeks. Engineering owned the code, but sales and content leads reviewed and edited the system prompt directly in the Console. Their changes went to a staging agent first, which meant that anyone could try a tweak before it reached customers.